One tournament bracket in an amateur-league scheduler is far more tangled than the rest, and the developer wants to choose a particular effort level for that job alone. The question is where the setting goes. In Claude Managed Agents (beta), `effort` is not among the top-level fields that a session can override; it belongs inside the `model` object of an `agent_with_overrides` value, the form of `agent` that changes configuration for a single session. A Python version, with `chosen_effort` as the developer's variable:

```python
session = client.beta.sessions.create(
    agent={
        "type": "agent_with_overrides",
        "id": agent.id,
        "model": {"id": "claude-opus-5-6", "effort": chosen_effort},
    },
    environment_id=environment.id,
)
```

The model `id` is restated because the override replaces the agent's `model` object in full. An effort level that the model doesn't support returns a 400 error.